After an error, the operator of a real estate listing crawler types "please continue," and the agent's background work disappears. The developer wants to know when a message does that.

In Claude Managed Agents (beta) with async tools, that work consists of scripts that make tool calls. On the primary thread, your next message ends open scripts after an `exhausted` error from outside a model request. An `exhausted` error is a `session.error` event whose `retry_status` has the type `exhausted`. Until that message, new calls can still run. On a subagent's thread, the next message to that thread ends scripts after any stop but the budget.

Two conditions hold: the message must come before the thread goes idle, and a script that waits only on you stays open. For the primary thread, the rule doesn't cover an error that comes as a thread starts to run again.